**Response of Remove Workspace From Service Account**

Remove Workspace From Service Account, in the Claude API's beta organization API, returns an object with three fields on success. `type` is `"service_account_workspace_member_deleted"`. `service_account_id` is the tagged service account ID (`svac_...`) named in the delete request, and `workspace_id` is the tagged workspace ID (`wrkspc_...`) named in it. The 200 response has this shape, with placeholder IDs:

```json
{
  "service_account_id": "service_account_id",
  "type": "service_account_workspace_member_deleted",
  "workspace_id": "workspace_id"
}
```

A 200 also comes back when the membership was already removed or the call was a no-op on the implicit default-workspace membership.